Overwriting a labeled file could strip its label, so Claude's Microsoft 365 connector refuses to replace a file's content when Microsoft reports any label on it, blocked or not. Other actions are stopped for files whose Microsoft Purview label is on the blocklist or can't be determined, a password-protected file being one example. For those files, rename, move, copy, and delete requests are refused, and an attempt to open or download returns a notice in place of the content. These rules belong to sensitivity label blocking, in beta for Enterprise plans.